**Glossary: four terms for one-turn instructions in the Claude Messages API**

**Mid-conversation system message.** An entry in the `messages` array with `"role": "system"`. It applies an instruction from that position onward, in contrast to the top-level `system` field that precedes the whole conversation.

**Render.** A system message renders when the model receives its text. The `clear_at` field decides how long that continues. With `"never"`, which is also what a message gets when the field is omitted, the text reaches the model at its position on every request that contains the message. With `"next_user_message"`, the text reaches the model only as long as no `role: "user"` message appears later in `messages`.

**Turn-scoped.** The name for a system message whose `clear_at` is `"next_user_message"`. It suits an instruction that matters for the current turn alone, such as a nudge for one step of an agent loop. The model sees it for that turn, and afterward it occupies a slot in the history without using tokens. Turn-scoped messages are in beta. A request that uses them must send the `mid-conversation-system-clear-at-2026-08-21` beta header, and the beta is available on the same models and platforms as other mid-conversation system messages.

**Cleared.** The state of a turn-scoped message once a later user message exists. No human has to type anything for this to happen, because a `user` message that holds only `tool_result` blocks counts. In a tool loop, every round of tool results that the application sends back therefore clears the turn-scoped reminders placed before it.

All four terms apply to this message, which renders until the next user message and is cleared from then on:

```json
{
  "role": "system",
  "clear_at": "next_user_message",
  "content": "Answer this one in a single sentence."
}
```